Tone shifts in the middle of some streamed replies have puzzled the quality team at an automotive repair help desk. The product streams Claude API responses with server-side fallback enabled, so another model can take over a response after a refusal. The team's transcripts are plain text, though, and nobody can tell whether a handover happened in a given reply or which model finished it.

Both pieces of information are available to the application. While streaming with server-side fallback, it can mark the point where another model takes over, and it can find the model that answered. The Claude Platform example "Streaming a response with server-side fallback" demonstrates both, alongside showing the text as it streams. Following it, the help desk can write a handover marker into each transcript at the right position and store the answering model beside the reply.